`aws sts get-caller-identity` is the check to run before deploying the setup file for Enterprise Frontier Safeguards (beta) customer-owned storage on Amazon S3. Its output should show the AWS account for your bucket. The step applies to both CloudFormation and Terraform deployments. First save the file from the Claude Console in an empty folder; with Terraform this matters because it loads every `.tf` file in the folder.

```bash
aws sts get-caller-identity
```